**How do I keep a long tool-calling turn from running on? I was planning to just lower `max_tokens`.**

Lowering it limits each request, which is a different thing from limiting the loop. A tool-calling turn in the Messages API spans several requests, because you send a new one whenever you return a tool result, and `max_tokens` applies to every one of them separately. With interleaved thinking, where Claude can reason again after each result, thinking can appear in any of those responses. A setting of `max_tokens=16000` therefore doesn't hold the full sequence to 16,000 tokens.

The feature meant for the turn as a whole is a task budget, which gives Claude a target for the turn. Use `max_tokens` for the per-request ceiling and a task budget for the turn-level target.